**Key rotation question: isn't the identity provider the only place in Keycloak that holds the key set of a self-hosted Claude Managed Agents deployment?**

No, the realm holds it in two places, and both need the new set at once. The first is the **JWT Authorization Grant** identity provider that represents the deployment, where the set is pasted into **Validating public key**. The second is the deployment's client, where the set is imported on the **Keys** tab as a **JSON Web Key Set**.

One step remains after both replacements. Open the deployment client's **Settings** tab and click **Save**. If you skip that click, a key that was removed from the set can keep working.